`method_type` is a required field on the `two_step_verification_method_added` and `two_step_verification_method_removed` activities in Anthropic's Compliance API feed (`GET /v1/compliance/activities`). It states the kind of two-step verification method that was added to or removed from a user's account. The listed values are `"sms"`, meaning codes sent by text message, and `"unspecified"`. More values may be added over time, so the two current ones are not a permanently closed set.